Google Play subscriptions to Claude follow their own upgrade rule. When upgrading, such as from Pro to Max, the subscriber is charged the full price of the new plan. The unused value of the previous plan is converted into extra days on the new plan, so the renewal date falls a few days later than a full month. The value of the remaining time is kept, but no discounted charge appears.